**Q: Should I build one giant MCP server that does everything and orchestrates it all itself?**

The Model Context Protocol (MCP) is designed for the opposite. One of its principles says servers should be extremely easy to build. Host applications take on the complex orchestration, which leaves each server to concentrate on specific, well-defined capabilities behind simple interfaces, keeping implementation overhead low.

A second principle says servers should be highly composable. Each one delivers focused functionality in isolation, and because they share the protocol, several servers can be combined. A files-and-Git server, a database server and an external-API server can sit side by side under one host instead of being merged into a single program.